An instructional coach reviewing a seventh-grade reading plan wants to know where the end-of-class check belongs and whether a handful of quick questions would do. The ELA (English language arts) reference of Anthropic's `k12-lesson-plan-creation` skill, in the GitHub repository anthropics/k12-teacher-skills, answers both points. The check is the exit ticket, and it is the last phase of the Lesson Sequence, the part of the plan that lists the lesson's phases in order.

Its content is registered once in the `shared` part of `lesson.json` and pulled into the plan with `from_shared:exit_ticket` under its phase header. The ticket is a single item rather than a set, and that item targets the hardest inference or application the standard requires. The coach should therefore find one demanding item at the close of the sequence.